**Q: Need the markup for an info panel, code block, table of contents, collapsible section and checklist in a Confluence page body.**

In Confluence storage format, the XHTML used for page bodies, macros are `<ac:structured-macro ac:name="...">` elements. The confluence plugin's API reference in Anthropic's claude-tag-plugins repository shows `info` and `expand` holding content in `<ac:rich-text-body>`, with a `title` parameter on `expand`. The `code` macro takes a `language` parameter and a CDATA `<ac:plain-text-body>`, and `toc` is self-closing. Task lists use their own `<ac:task-list>` element.

```xml
<ac:structured-macro ac:name="info"><ac:rich-text-body><p>Heads up.</p></ac:rich-text-body></ac:structured-macro>
<ac:structured-macro ac:name="code">
  <ac:parameter ac:name="language">python</ac:parameter>
  <ac:plain-text-body><![CDATA[print("hi")]]></ac:plain-text-body>
</ac:structured-macro>
<ac:structured-macro ac:name="toc"/>
<ac:structured-macro ac:name="expand">
  <ac:parameter ac:name="title">Details</ac:parameter>
  <ac:rich-text-body><p>Hidden content.</p></ac:rich-text-body>
</ac:structured-macro>
<ac:task-list><ac:task><ac:task-status>incomplete</ac:task-status><ac:task-body>Do the thing</ac:task-body></ac:task></ac:task-list>
```